Commercial Legal is a Claude plugin, an installable package for one legal practice area, listed in Anthropic's Claude for the legal industry guide. It reviews vendor agreements, non-disclosure agreements (NDAs), and SaaS subscriptions against the playbook that the user taught it. Sales-side work and purchasing-side work each get their own separate positions. Beyond contract review, Commercial Legal tracks renewals, routes escalations, and translates its findings for business stakeholders.